**I'm writing a client-side throttle for the Claude Messages API. Which token fields should I add up to track input tokens per minute?**

Add two of the three. The default ITPM limits count uncached input only:

- `input_tokens`, the tokens after the last cache breakpoint, count.
- `cache_creation_input_tokens`, the tokens being written to the prompt cache, count.
- `cache_read_input_tokens`, the tokens read from the cache, don't count.

Your throttle should therefore sum `input_tokens` + `cache_creation_input_tokens` and leave cache reads out. A common slip is excluding cache writes too; they do use up ITPM. Keep the timing in mind as well: the API estimates ITPM when a request begins, then adjusts that estimate during the request to match the number of input tokens actually used.